**Decision guide: three ways to retire a Plugin in Claude Enterprise**

A Claude Enterprise organization that wants to stop using a Plugin has more than one route. The Plugins API of the Claude API, which is closed to Claude Platform (Claude Console) organizations and to organizations with HIPAA readiness enabled, includes a Delete Plugin endpoint, but it suits only one of the cases below.

**You might want the Plugin back.** For an organization-owned Plugin, do not delete it. Change its organization-wide installation setting to `not_available`, which can be reversed later. Then look at the group settings. A group's setting overrides the organization-wide one for that group's members, so each of them has to be removed or changed as well.

**The Plugin is synchronized from a repository.** Remove it from the repository. The Delete Plugin endpoint refuses such a Plugin with HTTP 400.

**The Plugin is in a `manual` marketplace and should be gone permanently.** Call `DELETE /v1/organizations/plugins/{plugin_id}`. This is the only kind of Plugin that the endpoint can delete. The call erases the Plugin and each version in it, just as an administrator's deletion in claude.ai would.

Before choosing the third route, consider what else disappears. An organization-owned Plugin takes its installation settings with it. For a member-owned Plugin, the shares are withdrawn and the owner loses the Plugin.